Matching versions call for their own replacement procedure when a Windows device moves from the standard package of Claude Desktop on third-party (3P) to the offline package. This applies when one package is installed and its `Version` equals that of the offline package. An exit code of 0 from Anthropic's `Install-Claude.ps1` doesn't show a swap here: with a provisioned package, the script reports "Nothing to do." and the standard package stays. Running only `Add-AppxProvisionedPackage` strips the standard package's provisioning and stops with "The provided package is already installed", which is error `0x80073CFB`.